**When I merge queued outputs of a background tool call, which `status` wins, and how should the text be glued together?**

The newest output's `status` wins, and a line break goes between the text outputs. Async tools on Claude's Messages API allow one result per call in each `user` message, so late outputs (those sent after the first `"running"` answer) share one block:

```json
{
  "type": "tool_result",
  "tool_use_id": "toolu_01",
  "content": "Job 9: 3 of 4 shards copied.\nJob 9: all shards copied.",
  "status": "completed"
}
```

The first line was a running update and the second was the outcome, so the block is `completed`. There is one exception to merging: don't join a late output to the call's first running result.